A corporate trainer pauses capture during breaks in her all-day Zoom workshops. Her colleague's script marks a workshop as finished whenever capture halts, so sessions keep getting closed at lunchtime.

The cause lies in how `recording.stopped` is defined. According to the WebSockets event reference in the partner-built Zoom plugin (Anthropic's knowledge-work-plugins repository), this Zoom WebSocket event is triggered when cloud recording stops, whether it was paused or ended. Its sample is:

```json
{
  "event": "recording.stopped",
  "payload": {
    "account_id": "abcD3ojkdbjfg",
    "object": {
      "id": 1234567890,
      "uuid": "abcdefgh-1234-5678-abcd-1234567890ab",
      "recording_start": "2024-01-25T10:01:00Z",
      "recording_end": "2024-01-25T11:00:00Z"
    }
  }
}
```

The sample's `payload.object` has `id`, `uuid`, `recording_start` and `recording_end`, with no field that separates a pause from an ending. Her colleague keeps `recording.stopped` for noting those times and closes the workshop on `meeting.ended`, which is triggered when a meeting ends.